After one malformed reply, a meal-delivery ordering assistant retries inside the same conversation, and the developer finds the bad reply still sitting there. The assistant is built on message threads on Claude Platform and uses structured outputs, which hold Claude's JSON and strict tool calls to a schema.

The reply stopped with `schema_enforcement_failed`, the stop reason that models later than Claude 5.5 can return when output doesn't match the schema. Such a response has to be left out of the conversation history, but on message threads it can stay in the thread. The fix is to send the retry in a new create request, starting a new thread without that response.

Streaming code needs one more branch: a thread stream that has already sent part of a strict tool call ends with an `error` event.